Long documents rarely fit in a search result. When the detail a user asks about sits inside a specification, an article or a documentation page, the snippet returned by web search (`web_search_20260209`) may capture only part of it. Claude needs the entire page in order to point to particular passages. In the Claude API, the tool to add beside web search for this purpose is web fetch, declared in the `tools` array as:

```json
{ "type": "web_fetch_20260209", "name": "web_fetch" }
```